Reading a launch review on the train, an outside attorney wants to tell which authorities came from the firm's databases, which came from an internet search and which the product manager had pasted into the planning document.

The launch-review skill in Anthropic's product-legal plugin (claude-for-legal repository) tells Claude to tag every citation with its source, so the origin stays visible:

- A citation retrieved by a tool keeps that tool's tag: `[Westlaw]`, `[CourtListener]`, `[regulator site]` or the MCP tool name.
- A citation from a web search remains `[web search — verify]`.
- A citation supplied by the user, in the PRD (the product requirements document) or seed materials, remains `[user provided]`.

Citations from model knowledge use separate tiers: `[settled]`, `[verify]` and `[verify-pinpoint]`. The skill says never to strip or collapse the tags, so the product manager's pasted citation should still read `[user provided]` in the finished memo.